**The `srt_win_outdated` error in Anthropic Sandbox Runtime**

`srt_win_outdated` is the error with which an Anthropic Sandbox Runtime (srt) session on Windows (alpha) refuses to start when the `srt-win` binary does not report the capabilities the library needs. The library relies on `srt-win` to write a session's read denies. The refusal happens whether or not a profile read grant, which opens parts of the user's profile to sandboxed commands, is recorded at that moment. The library and `srt-win` can be different builds when a program embeds its own.